Hand-picking which tools to give Claude can stop being practical as a tool library keeps growing. A similar problem appears when an application has to cover domain-specific APIs with hundreds of endpoints, whether they are internal microservices, third-party integrations or database operations. Both circumstances are listed in the Claude Cookbook recipe "Tool search with embeddings" (November 24, 2025) as reasons to consider tool search, the pattern in which Claude queries for relevant tools when it needs them.